**`confirm:cycleMode` in Claude Code**

`confirm:cycleMode` is an action in Claude Code's `Confirmation` keybinding context, which applies to permission and confirmation dialogs. It is bound to Shift+Tab by default, and its effect depends on the prompt's state. On a file permission prompt with a comment field open, it closes that field. If no field is open, it selects the option that allows the action for the rest of the session, provided the permission prompt offers such an option.